**Q: Anything for tickets in the ElevenLabs plugin for Claude?**

Yes, its Claude marketplace listing shows four tools with "triage ticket" in their names:

```
agents_create_triage_ticket
agents_create_manual_triage_ticket
agents_add_triage_ticket_comment
agents_add_triage_ticket_turn_comment
```

Judging by the names, they divide into two pairs. The first pair creates tickets: `agents_create_triage_ticket` and its manual counterpart, `agents_create_manual_triage_ticket`. The second pair adds comments: `agents_add_triage_ticket_comment` and `agents_add_triage_ticket_turn_comment`. These four belong to the tool list of the ElevenLabs plugin, which connects Claude to an ElevenLabs workspace so that users can build and manage ElevenAgents, the ElevenLabs voice and chat agents, from a Claude chat.